**Q: I rushed through the intake for a demand letter and it's honestly pretty bare. Can `/demand-draft` in Anthropic's litigation-legal plugin flesh it out while it writes the letter?**

No, rewriting the intake is outside what the skill does. The intake is the `intake.md` file for that demand, which `/demand-draft` loads before drafting. If it is thin, the skill tells Claude to send you back to `demand-intake`, the step where the intake is completed. The skill, published in the claude-for-legal GitHub repository, gives the reason directly: "The draft is only as good as what it reads from." Fill in the missing details through `demand-intake` first, then run `/demand-draft` on the fuller intake.